**A developer moved teams and should lose access to the old team's workspace but keep everything else. Safest way in the Claude Console?**

Set the filter before touching the row. On the Members page (`platform.claude.com/settings/members`), choose the old team's workspace in the **Workspace** dropdown. This step matters: while the dropdown shows **All**, the **Remove member** action removes the person from your whole organization, not from a single workspace.

With the right workspace selected, go to the end of the developer's row, open the **More actions** menu (three dots), select **Remove member**, and click **Remove** to confirm. Organization admins and billing members can't be removed from workspaces while they hold those roles.